**`next_page` and `page` in List Workspace Rate Limits**

`next_page` is a response field of the Claude API's List Workspace Rate Limits endpoint. It holds an opaque cursor string for the next page of results, or `null` when no entries remain beyond the current response. When the `limit` query parameter truncates the result, send that cursor back as the `page` query parameter to fetch the remaining entries. Here `$NEXT_PAGE` holds the cursor from the previous response.

```bash
curl "https://api.anthropic.com/v1/organizations/workspaces/$WORKSPACE_ID/rate_limits?limit=10&page=$NEXT_PAGE" \
    -H 'anthropic-version: 2026-10-21' \
    -H "Authorization: Bearer $ANTHROPIC_API_KEY"
```